The Preserved thinking page, published by Anthropic, answers two per-model questions: which Claude models run the preserved thinking check, and what a failed check does on each of them. It is required reading ahead of four kinds of cost-saving change to Claude API requests, namely edits to conversation history, edits to the `system` prompt, edits to `tools`, and a model switch. The page also governs which history edits are valid, and it should be read before the change is proposed.